**Design note: lasting effects of getting Enterprise Frontier Safeguards access**

An organization on Claude Models on Google Cloud (Anthropic managed) gains Enterprise Frontier Safeguards (EFS, beta) by accepting its terms, and the effects extend past the workspaces intended for EFS.

**Compliance API.** Acceptance turns on the Compliance API, which begins recording activity. It turns on for the accepting organization and for every other eligible organization linked to the same Verification Portal profile, and an organization linked later can get it as well. A Claude Console organization that has EFS can't turn the Compliance API off by itself. The API doesn't spread to a parent organization or to other organizations under that parent.

**Anthropic Human Review.** After acceptance, an Organization Admin is able to turn it off.

**Access Transparency.** This feature records access by Anthropic personnel to the data it covers, and once on it stays on. On this platform and on Claude Platform it activates per workspace, on any of three actions: turning on EFS, attaching a customer-managed key, or turning off Anthropic Human Review. Claude Platform on AWS has only the first two triggers. A company that offers EFS to its customers follows different Access Transparency rules, solely in the organization that carries customer traffic.

**Retained copies.** Workspaces configured to retain data, whether in Anthropic-managed storage or the organization's own bucket, may keep copies of API requests and responses. Changing workspace or organization settings afterward doesn't remove copies already kept. The team can read a copy only when **Safety Case and Transcript storage** is connected or Anthropic flags the copy for review.